**Q: Max size of one Claude message batch?**

A single batch in the Claude Message Batches API holds up to 100,000 requests or 256 MB. A batch is the group of Messages API requests that you submit together to `POST /v1/messages/batches` for asynchronous processing. Keep an eye on both figures when you plan a job. Short text prompts are likely to run into the 100,000 count first, while large requests can reach 256 MB with far fewer entries. For example, a job of 250,000 small prompts exceeds the request count, so you would divide it across at least three batches.